An older Claude Desktop configuration may hold a setting meant to run tools in an isolated virtual machine (VM) and not on the host, at the cost of slower file access and no host-process tools. On third-party deployments that setting now does nothing, since the app has stopped reading it and disregards whatever value it holds. It is the deprecated boolean `requireCoworkFullVmSandbox` (default false, since version 1.2581.0). Administrators should delete it from the configuration, and the Admin Console does not offer it.